**`cmek_key_disabled`, `storage_bucket_unreadable` and `customer_storage_refusal_unattributed`**

`cmek_key_disabled`, `storage_bucket_unreadable` and `customer_storage_refusal_unattributed` are three codes that may appear in `error.details.error_code` when `GET /v1/compliance/review/items/{item_id}` returns a 400. That endpoint is Get Review Item, the beta call in the Claude API's Compliance API that retrieves a flagged message. Any of the three codes means that access to your encryption key or your storage bucket was refused.